**Worked example: a regional launch with Webflow and Claude**

Suppose a marketing team runs its website on Webflow and wants to open it to a new region. This hypothetical case shows where the features described in Webflow's Claude Marketplace listing would apply.

**Step 1: Set the rules.** Before anything changes, the team configures Webflow's agent controls: roles, approvals, page branches, and staging. The listing says these keep updates on-brand whether a human or an agent makes them.

**Step 2: Bring in Claude.** Claude works with Webflow's MCP server, which lets it operate directly in the team's Webflow site. In the listing's words, this means building, managing, and optimizing sites "with context, control, and governance."

**Step 3: Localize.** The new region calls for localized design, translated text, and SEO (search engine optimization). Webflow handles all three in one workflow, and the listing's claim is that regional launches go live without rebuilding each site.

**Step 4: Handle the content.** The team also has content held in Webflow's CMS, its content management system. With Claude, the team can create, edit, and publish that CMS content in bulk, and can do so across locales, the regional versions of the site.

**Step 5: Check what changed.** After launch, someone asks about an edit to a particular page. The team turns to the audit log, where, according to the listing, every change is traceable. That covers updates from the designers and marketers as well as those made by Claude.